**Pre-launch checklist for a pull-request agent in Claude Managed Agents (Python SDK)**

Work through these items before running an agent that should edit a repository and open a pull request.

**1. The built-in toolset is enabled, with the web tools off.** `default_config` sets the behavior for the toolset as a whole, and `configs` adjusts tools by name:

```python
toolset = {
    "type": "agent_toolset_20260401",
    "default_config": {"enabled": True, "permission_policy": {"type": "auto"}},
    "configs": [
        {"name": "web_fetch", "enabled": False},
        {"name": "web_search", "enabled": False},
    ],
}
```

Leave `web_fetch` and `web_search` disabled unless the job needs the web.

**2. The GitHub MCP server appears in two places.** `client.beta.agents.create` receives `mcp_servers=[{"type": "url", "name": "github", "url": "https://api.githubcopilot.com/mcp/"}]`, and `tools` contains `{"type": "mcp_toolset", "mcp_server_name": "github"}` next to the toolset above. Confirm that the two `"github"` strings are identical. Pull requests depend on this server, because a mounted repository supplies only filesystem and git access.

**3. The session mounts the repository.** Pass this list as `resources` to `client.beta.sessions.create`:

```python
resources = [{
    "type": "github_repository",
    "url": "https://github.com/owner/repo",
    "authorization_token": os.environ["GITHUB_TOKEN"],
    "checkout": {"type": "branch", "name": "main"},
}]
```

**4. A second credential is present.** `GITHUB_TOKEN` above is the repository clone token and does not log the agent in to the MCP server. The MCP OAuth credential sits in a vault, which the same session call attaches with `vault_ids=[vault_id]`.

**5. The environment lets the MCP server through.** When the environment uses `limited` networking, set `allow_mcp_servers: true` or add the MCP server's domain to `allowed_hosts`. Without one of these, session creation fails with a 400 that names the blocked hosts.